**Whose account pays when several people share Claude?**

Hana manages a customer support team and has connected her Claude account to Slack. She hesitates to pull Claude into a private conversation with two shift leads, because she assumes every request will count against her own seat.

Claude Tag handles a Slack group DM, a direct message among several people, differently from a one-to-one DM. In a group DM, Claude acts with its own service accounts, and the work bills to the organization, not to the seat of the person who asked. Hana can start the group DM with her shift leads and Claude, and the organization is billed for the work there.

A one-to-one DM follows another rule. For a person who has connected a Claude account, as Hana has, a one-to-one DM with Claude runs on that person's own account instead of Claude's service accounts.